**Wrapper scripts and credential renewal**

A wrapper script is an executable that a Claude Code self-hosted runner starts in place of the Claude Code binary, and credential values it exports aren't renewed while Claude Code runs. A session can outlive its Amazon Bedrock or Google Cloud Agent Platform credential, so long sessions need a method that renews itself, such as a file-based web identity. Claude Code reads AWS credentials from its environment, so if the wrapper already exports AWS credentials for other work, Claude Code can sign model requests with them. Self-hosted environments are in public beta on Team and Enterprise plans.